# Worked example: trimming and rejoining a broken stream in Python

An app using the Python SDK streams a Claude Opus 5.5 reply from the Messages API, and the connection drops mid-word. It plans to resume by sending Claude the saved text, which works for text only on Claude 4.6 and later models. The variable `partial` holds what arrived:

```python
partial = "It accepts traffic and distri"
```

The app first removes the last word so the saved text ends on a whole word, an approach meant for languages with spaces between words. This code belongs in the `except` block that caught the interruption:

```python
parts = partial.rsplit(maxsplit=1)
if len(parts) < 2:
    raise
saved, last = parts
gap = partial.rstrip()[len(saved) : -len(last)]
```

Now `saved` is `"It accepts traffic and"`, `last` is `"distri"`, and `gap` is one space. Had a line break preceded the removed word, `gap` would hold that line break. Had only `"It"` arrived, `parts` would have one item and the original error would be raised again, since nothing could be resumed.

The second request returns text into `rest`, and the join has three branches:

```python
if not rest:
    reply = partial
elif rest[0].isspace() or rest[0] in ".,;:!?)":
    reply = saved + rest
else:
    reply = saved + gap + rest
```

- With `rest = "distributes it."`, the gap returns: "It accepts traffic and distributes it."
- With `rest = " spreads it."`, the leading space is already present, so no gap is added: "It accepts traffic and spreads it."
- With an empty `rest`, `reply` stays equal to `partial`.

The second case shows Claude choosing a different word while "distri" is still displayed. The app redraws the screen from `reply` for that reason.